**`installation_preference` in the Python SDK**

`installation_preference` is the argument that carries a plugin's installation setting in the Python SDK for the Plugins API (Claude Enterprise only). With `"organization"` as the target, the value applies organization-wide:

```python
client = anthropic.Anthropic()

setting = client.organization.plugins.installation_settings.update(
    "organization",
    plugin_id="plugin_01Hq3vX8kZcN2mB7pR4tY9wL",
    installation_preference="required",
)

print(f"plugin_id: {setting.plugin_id}")
print(f"installation_preference: {setting.installation_preference}")
```

The returned object exposes `plugin_id` and `installation_preference`. Setting this value ends inheritance from the marketplace default, and the plugin goes back to that default only when the organization-wide setting is removed.